`/model` is the Claude Code command for changing the model during a session. Typing it brings up a menu, and the user chooses a model from that menu. The change takes effect immediately. On the Pro, Max, and Ultra plans, Claude Sonnet 4.6 has not appeared in the list since December 17, 2026.

```
/model
```